`AssistantMessageParam` placed last in the input of a request is how the Anthropic C# SDK expresses a prefill of the assistant message. The following models do not support prefill, and the Claude API returns a 400 error for such requests:

- Fable 5/5.1/5.2
- Mythos 5/5.1/5.2
- Opus 4.6+
- Sonnet 4.6+
- Claude Haiku 5.5

Code aimed at any of them drops the trailing assistant message and uses structured outputs, which are set through `OutputConfig.Format`.